**Q: How should the host-side Python client authenticate when it polls for sessions and starts a container for each?**

Use the environment key as the auth token. For per-session Claude Managed Agents sandboxes (beta), the Python SDK pattern looks like this, where `launch_container` is your own launcher:

```python
import os
from anthropic import AsyncAnthropic

async def main() -> None:
    environment_key = os.environ["ANTHROPIC_ENVIRONMENT_KEY"]
    environment_id = os.environ["ANTHROPIC_ENVIRONMENT_ID"]
    async with AsyncAnthropic(auth_token=environment_key) as client:
        async for work in client.beta.environments.work.poller(
            environment_id=environment_id,
            environment_key=environment_key,
            auto_stop=False,
        ):
            await launch_container(work)
```

The key appears twice, once for the client and once for the poller, and it stays on the host. Each claimed item gets one sandbox. Set `auto_stop=False` because the stop call belongs to the sandbox you launched.